The simple streaming loop for custom tools, the short synchronous Python example for Claude Managed Agents, has a gap around interrupts. An interrupt can close a tool call before the tool has started, for instance while a person is still deciding whether to approve it. The loop runs the tool anyway. Clients that need a closed call to stay unexecuted should be based on the reference custom tool loop, which handles this case.